**Calling `/v1/compliance/organizations/{org_uuid}/users`**

The List organization users endpoint of the Claude Compliance API returns one organization's user records, sorted by join date ascending, and accepts `limit` and `page`.

```bash
curl --fail-with-body -sS -G \
  "https://api.anthropic.com/v1/compliance/organizations/91012d09-e48b-438e-a489-1bebfd8fa6f9/users" \
  -H "x-api-key: $ANTHROPIC_COMPLIANCE_ACCESS_KEY" \
  -H "anthropic-version: 2026-10-21" \
  --data-urlencode "limit=500"
```

Each record has `id`, `full_name`, `email`, `organization_role`, and `created_at`. The required scope is `read:compliance_user_data`, not `read:compliance_org_data`. Without it the call returns 403 Forbidden, so a Compliance Access Key meant for directory enumeration should be created with both.